A board-game shop's rules helper, written in Go, treats its Claude API request structs as a file format. It writes them to disk, reads them back into the same structs, and writes them out again. Weeks later, some saved files are shorter than the originals, although no call ever failed.

The Anthropic Go SDK's parameter types, those with `Param` in the name such as `MessageNewParams` or `ToolUnionParam`, are designed for outgoing requests only. Turning one into JSON works correctly. Going from JSON into the struct and back to JSON is not fully supported, and values can drop out without any error.

To reload a `MessageNewParams` without loss, keep the original bytes, call `UnmarshalJSON`, then attach the bytes with `param.SetJSON` (SDK v1.20.0 or later). The SDK then sends those bytes instead of the struct's body fields. A value that is itself a union, such as a single `ToolUnionParam`, skips `UnmarshalJSON`.